**Model ID is switched to Mythos 5.2 and requests return 200. Our parser reads the content straight away, like it always has. Anything left to do?**

Change the order in the parser. Code calling Claude Mythos 5.2 should handle `stop_reason: "refusal"` and read `stop_details.category` before it reads the response content.

Beyond that, a migration from Claude Mythos 5.1 calls for measurement and review. Re-run your effort sweep, comparing the `effort` levels that control how deeply the model thinks. Take new baselines for cost and latency instead of reusing the Claude Mythos 5.1 numbers. Finally, review the system prompts, skills and other instructions you carried over, since they were designed for an earlier model.